**Deciding whether the test call succeeded**

Success for a Claude Enterprise MCP tunnel test means a `200` or `202` logged at the moment Claude made the tool call. Seeing `401` is no cause for concern if it came before the member signed in. Any other code, or the absence of an entry for the call, means tracing where the request failed. These codes are your MCP server's response, recorded as `status` on the `request completed` line from `mcp-proxy`, and `request_host` tells you which line matches your connector's hostname.